**I came across the IPGeolocation.io MCP Server and assumed it only tells you where an IP address is located. Is that all it does?**

No, IP geolocation is one of seven areas. The IPGeolocation.io MCP Server, the official MCP server from ipgeolocation.io, provides 16 tools in total. Besides IP geolocation, they cover IP security, abuse contact lookup, ASN data, timezone lookups and conversions, astronomy data, and user-agent parsing. The tool names show the range: `lookup_ip` sits alongside `check_security`, `get_abuse_contact`, `lookup_asn`, `convert_timezone`, `get_astronomy` and `parse_user_agent`, among others in the set of 16.